**Q: Claude rewrote part of my deck and I liked the old version better. Will its edits be listed under "Claude" somewhere so I can roll them back?**

Look under your own name instead. Claude for Google Workspace, the beta sidebar for Google Docs, Sheets, and Slides, makes its changes in place, directly in the document, spreadsheet, or deck, and Google records them as yours. They appear in File, Version history like any edit you make by hand. You have two ways to go back. Undo reverses the last change. For anything further back, open version history and restore an earlier version of the deck from before Claude's rewrite.